**Data residency for a Managed Agents agent**

Before creating an agent in Claude Managed Agents, a developer can decide where its model inference should take place. That decision is recorded in the `model` object at agent creation, and it can be overridden for one session that should run elsewhere. The option arrived on August 7, 2026, and the field that carries it is named `inference_geo`.